**Changing course mid-session without invalidating thinking**

Twenty turns into a coding session, an application needs to give Claude new instructions, and the conversation is getting long. If the model has preserved thinking, regenerating the system prompt or tools, altering past messages, or condensing old turns where they sit would void each thinking block that follows, and the request might fail with a 400 error. Leave the existing history intact and turn to two Claude Platform features instead: mid-conversation system messages and server-side context management.